**Scope of the cost limit per task**

The cost limit per task in a measured latency search on a Claude API workload covers the whole configuration. That holds where the task runs subagents too. The subagents' model and effort are not simply fixed: they make up a separate axis, and it is searched by the same method used for the main model. Whatever mix of main-model and subagent settings is tested on the eval, the entire configuration is what gets compared with the limit.